`Set-ExecutionPolicy -ExecutionPolicy RemoteSigned -Scope CurrentUser` is a PowerShell command that allows locally created scripts for your user on Windows. It is one fix for the error `running scripts is disabled on this system`, which can appear when Claude Code is installed or run through npm and the execution policy blocks npm's `.ps1` launchers (`npm.ps1` or `claude.ps1`). Run it, then retry whatever failed:

```powershell
Set-ExecutionPolicy -ExecutionPolicy RemoteSigned -Scope CurrentUser
```